"If I remove this rule, can Claude still get to the translation vendor?" asks a developer at a language-learning app, who wants her admin tool to preview the outcome before anyone clicks remove.

The rule is a domain entry in a Claude Tag Bundle, managed with the Claude Tag API (beta, Claude Enterprise organizations only). After deletion, three things decide whether Claude reaches the hosts it named:

1. The domain entries that remain.
2. The credentials, since requests that a credential matches need no domain entry.
3. The environment, Claude's sandbox, whose network access setting applies when nothing matches.

Her preview has to consider all three. Listing a Bundle's domain entries leaves out hosts that credentials allow, so the tool should read the Bundle's credentials as well. It should also warn that access can end up wider than before, whether the deleted entry allowed or blocked.